**The cost of documenting a Skill before testing the need**

Imagined problems are easy to write about, and a long `SKILL.md` drafted up front can fill with guidance for requirements that never show up. To keep an Agent Skill aimed at real problems, build the tests of known gaps before the bulk of the writing, then add only as much text as it takes to address those gaps and pass. This order of work is known as building evaluations first.